A write-up about evaluation methods cannot tell a team whether to ship a revised Claude app. Answering that takes something executable: an eval that runs the app on example inputs, grades the outputs, and has earned the confidence of the person relying on it. Producing an eval of that kind, one fit to inform a decision to deploy, is the goal of the `/claude-api build-eval` command in the `claude-api` skill.